Filling in history calls for a different cursor than keeping up with new events. Incremental reads of the Compliance API Activity Feed move toward newer activities by saving `first_id` and sending it as `before_id`. A backfill travels the other way, so the value to save is `last_id` and the parameter that carries it is `after_id`.

```text
incremental read: GET /v1/compliance/activities?before_id={first_id}
backfill:         GET /v1/compliance/activities?after_id={last_id}
```